No match by `sub`, no match by email address: the person returning from Claude's approval page is new to your product. Hold off on creating the account until you've presented your privacy policy and your own terms. Separately, decide what happens to users who someday lose access to Claude. Both tasks fall to the developer who lets people sign up with Claude while adding a connector, a feature offered as a Beta Service.